"There must be a setting past the top of the list," says a developer whose chemistry-lab assistant plans multi-step syntheses. She has been guessing at unlisted values to squeeze out more thorough plans.

No hidden effort level exists above the documented Effort values for the Claude API. Extra thoroughness comes from structure around a documented value. Anthropic's orchestration mode example, a session-level switch that fans work out to parallel subagents, uses these constants in Python:

```python
MODEL = "claude-opus-5-6"
EFFORT = "xhigh"
```

Two more pieces supply the rest. Mid-conversation system messages, on models and platforms that support them, tell the model the mode is active. The Workflow tool's description gives standing consent to run a workflow for every substantive task without asking. Her synthesis planner can copy that pattern, keeping in mind that many subagent conversations multiply token usage.